A service account with the `developer` organization role can list webhook endpoints but can't create one, because creation needs `admin`. Its create request lacks the required permission and returns a `403`. Look in the error for the name of the missing permission. This is the role check for organization webhooks, the beta Claude API feature whose endpoints are managed with the Admin API under `/v1/organizations/webhooks`.